For a greenhouse-monitoring service, a developer is writing a small inspector that prints the HTTP body of a Claude reply one line at a time. A reviewer asks what closes the response if the loop stops early.

In the Anthropic Python SDK, `.with_streaming_response` lets code stream the response body itself, and it has to be used as a context manager (a `with` block). That block is what reliably closes the response.

```python
from anthropic import Anthropic

client = Anthropic()

with client.messages.with_streaming_response.create(
    max_tokens=1024,
    messages=[{"role": "user", "content": "Summarize today's humidity readings."}],
    model="claude-opus-5-6",
) as response:
    print(response.headers.get("request-id"))

    for line in response.iter_lines():
        print(line)
```

Within the block, `response.headers.get("request-id")` returns a header and `response.iter_lines()` steps through the body. This suits an inspector that cares about the HTTP body. Receiving Claude's output as events is a separate feature, called streaming responses.